The Claude Science desktop app, the standalone version of Claude Science, stopped being accessible on one of two dates, depending on the plan. Pro, Max, Ultra and Team plans had access until it ended on December 16, 2026. Enterprise plans had access until it ended on January 8, 2027. Claude Science itself is now in Claude.